**Three PDF jobs and the feature behind each**

An invoice pipeline built on Claude's PDF support might face three needs. Pulling particular values out of each invoice to serve as tool inputs calls for tool use. Working through a high volume of invoices calls for batch processing with the Message Batches API, which processes many PDFs in one request. Analyzing one document again and again performs better with prompt caching. All three features combine with PDF support in the Claude API.